**Getting scattered work data in front of Claude**

Priya manages a small product team. Every Monday she copies paragraphs out of Google Drive documents, pastes in Slack threads, and drags over snippets from the team's GitHub repository, all so that Claude can help her write a status update. The copying takes longer than the writing.

What she needs is Connectors, a feature of the Claude apps. Connectors give Claude access to a person's tools and data in Google Drive, GitHub, Slack, Microsoft 365, or any MCP server (MCP is an open standard). They are the feature to pick whenever the wish is "I want Claude to see my files, Slack messages, calendar, or codebase." Priya can browse the Connectors Directory, which is available on all Claude plans, and connect the services where her team's work already lives.